**Per-user configuration in the Claude Office add-in**

The `claude-for-msft-365-install` plugin, published in the anthropics/financial-services GitHub repository, is admin tooling for pointing the Claude Office add-in at an organization's own cloud. Its `/claude-for-msft-365-install:update-user-attrs` command handles settings that differ from person to person, such as tokens and region overrides. It stores them as Azure AD extension attributes, which are named values written on a user.

An admin does not create any schema. Eight attributes are already registered on Anthropic's Entra app (`c2995f31-…`), and the only work is writing values. A value is written on the user through Microsoft Graph under the name `extension_c2995f3111e74882b7a7ef9def0a0266_<key>`. The add-in then reads it back from the user's ID token, where it appears as the claim `extn.<key>`.

| Key | Per-user purpose |
|---|---|
| `gateway_token` | An API key for each user, allowing rotation |
| `gateway_url` | Sending different teams to different gateways |
| `gcp_project_id` | Placing teams on different GCP projects |
| `gcp_region` | A data-residency override |
| `google_client_id`, `google_client_secret` | A separate OAuth client per team, which is uncommon |
| `aws_role_arn`, `aws_region` | Different Bedrock roles by team |

The list is closed. Anthropic's app issues `extn.*` claims for these eight attributes and no others, so a value stored under a different attribute name never reaches the add-in.

The mechanism also depends on one setting in the manifest, the add-in's XML configuration file: `entra_sso=1`. Without it the add-in never acquires an Entra token, so it never reads the attributes, and they silently do nothing.